**401 `authentication_error`: when to link the customer again**

A 401 `authentication_error` from the Claude API on a request with a customer's access token doesn't always call for new linking. In Claude Platform linked billing (beta), linking ties a customer's Claude organization to one of your user profiles. Link the customer again only in these cases:

- Their user profile shows as **Unlinked**.
- You hold no refresh token for them.
- The token refresh returns `invalid_grant`.

Otherwise, use the customer's newest access token or refresh the OAuth tokens.